Greta wrote a small script that Claude Code runs before each tool call to stop edits to generated files. The script sometimes hangs and has crashed once or twice. She wants to try having Claude batch its tool calls into scripts, and she needs to know what happens to an edit when her check misbehaves.

Her script is a `PreToolUse` hook, and the batching feature is Code Mode, an experimental Claude Code feature in which Claude writes JavaScript that makes the tool calls. By default in Code Mode, the outcome depends on how the hook goes wrong:

* When a `PreToolUse` hook doesn't finish, the tool call is refused.
* When the hook fails in another way, the call can still run.

So a hang leads to a refused edit, but Greta can't count on other failures to block one. She should fix the crashes before relying on the hook in Code Mode.